https://claude.ai/admin-settings/tunnels is the address of **Organization settings > Tunnels** in claude.ai, where an MCP tunnel's page is opened in Claude Enterprise. The person who opens it is an Owner, a term that covers both the Owner role and the Primary Owner role. When a wrong tunnel domain or ID is being corrected, the Owner reads the right values on the correct tunnel's page and looks there for the install's certificate authority (CA).